`linkedin-neutral-poll-post` is a skill in LinkedIn Posts Skills - Automations.app, a Claude marketplace plugin. It designs a neutral organic LinkedIn poll, along with accompanying text, to explore a professional question. The listing specifies that it does so without treating the poll's convenience sample as representative research.